**`processing_status`**

`processing_status` is the field on a Message Batches API batch object that tells whether the batch is still running. A batch is a set of Messages requests handled asynchronously. In the Claude Cookbook tutorial published October 8, 2024, the field reads `'in_progress'` while requests are being processed and changes to `'ended'` when processing is finished. The tutorial reads it through the beta namespace of the Anthropic Python SDK.

```python
import anthropic

client = anthropic.Anthropic()
batch = client.beta.messages.batches.retrieve("msgbatch_011FAkvqkL8pEskdyS3xdmNW")
print(batch.processing_status)  # 'in_progress', later 'ended'
```